"Resume scans" is the control that restarts a paused project in Claude Security, the vulnerability scanning beta on Enterprise plans. Projects moved from the earlier version, retired November 23, 2026, arrived paused if they had no active scan schedule. The project's owner, or anyone with the Full role on it, can click "Resume scans" provided they have access to the repository. Resuming turns on continuous monitoring: Claude reviews all the code in the project and keeps reviewing it, charged at token cost.